# Code review: a slow planning agent in a Claude Code workflow script

The change under review touches a Claude Code dynamic workflow, a JavaScript script that orchestrates subagents through `agent()` calls. The author saw one agent listed in `/workflows` with a `(retry 1)` suffix and the detail `attempt 2 (stalled)`, and proposed setting `CLAUDE_ASYNC_AGENT_STALL_TIMEOUT_MS`. The line in question:

```javascript
const plan = await agent(prompt)
```

**Comment 1: the label.** It means the agent's output stopped arriving for long enough that Claude Code started it over from the same prompt. That restart is automatic. Any files the stalled attempt had already changed are still changed.

**Comment 2: what counts as silence.** The stall window is how long Claude Code waits for an agent's output before ending the attempt. Waiting on the agent's own tool calls or on a usage-limit reset is not counted, so a slow shell command doesn't use up the window.

**Comment 3: scope.** The environment variable extends the window for every agent, and for subagents outside workflows as well. Only one agent needs more time here, so pass `stallMs` in milliseconds on its call:

```javascript
const plan = await agent(prompt, { stallMs: 1800000 }) // 30 minutes
```

**Comment 4: failure handling.** This call is awaited directly, so if it fails after its restarts run out, the whole run ends with the error. An agent called inside `parallel()` or `pipeline()` behaves differently: the run continues and receives `null` where the result would have been, so code reading those results should expect `null`. After either kind of failure, ask Claude to relaunch the workflow for another try.